**The nutrition field that is always empty**

A meal-tracking app written in Python asks Claude for nutrient amounts, modeled in Pydantic as `dict[str, float]`. Every call succeeds and no exception appears, yet the field is `{}` each time.

The cause is how dictionary fields are handled with structured outputs, the Claude API feature that holds a response to a JSON schema. The Python SDK sends a `dict[str, float]` field as an object with no keys, and the TypeScript SDK treats `z.record()` the same way. The field returns as `{}` without any error.

Two fixes exist. When the nutrients are known ahead of time, list them as named keys. When they vary by meal, use an array of `{key, value}` items:

```json
{
  "type": "array",
  "items": {
    "type": "object",
    "properties": {"key": {"type": "string"}, "value": {"type": "number"}},
    "required": ["key", "value"],
    "additionalProperties": false
  }
}
```